Callum manages a hotel's guest relations desk and is packaging his reply standards for Claude. He has filled in a name and a short summary at the top of the file. Now he is torn between leaving the rest blank and pasting in the entire staff handbook.

Neither suits a custom Claude skill, which is an organization's own package of know-how for Claude. Besides its YAML frontmatter (the `name` and `description` fields), the `SKILL.md` file must contain instructions in markdown. Those instructions give Claude clear guidance, examples of usage, and any constraints or rules. For Callum, that means explaining how a complaint reply is structured, showing two or three sample replies, and listing rules such as never promising a refund amount. The recommended size for the instructions is under 5,000 tokens, so he should select what applies to guest replies and leave out the rest of the handbook.